**I've done plenty of OAuth, but I can't work out where the client secret and refresh token belong in a Claude Managed Agents vault credential. Top level of `auth`?**

Both belong one level down or more, inside `refresh`. For an `mcp_oauth` credential (an OAuth credential for an MCP server, kept in a Managed Agents vault, beta), the `refresh` block holds five keys: `token_endpoint`, `client_id`, `scope`, `refresh_token` and `token_endpoint_auth`. The client secret is nested within that last key, next to its `type`. In the PHP SDK, this entry goes in the `auth` array passed to `$client->beta->vaults->credentials->create`:

```php
'refresh' => [
    'token_endpoint' => 'https://slack.com/api/oauth.v2.access',
    'client_id' => '1234567890.0987654321',
    'scope' => 'channels:read chat:write',
    'refresh_token' => 'xoxe-1-...',
    'token_endpoint_auth' => [
        'type' => 'client_secret_post',
        'client_secret' => 'abc123...',
    ],
],
```

The values shown are placeholders for a Slack MCP credential.